An administrator may want Claude Desktop's window to show a custom name for the agency's Claude for Government connection, but the device profile cannot make such a name persist. After a user signs in and the app downloads that user's configuration, the profile's naming values are thrown away. The keys concerned are `deploymentDisplayName` and `deploymentDisplaySubtitle`, and a Claude for Government fleet profile should not set either of them.